Turning an HTTP error status into a specific exception happens in three tiers in the Anthropic C# SDK (anthropics/anthropic-sdk-csharp). Six dedicated subclasses of `AnthropicApiException` come first: `AnthropicRateLimitException`, `AnthropicNotFoundException`, `AnthropicForbiddenException`, `AnthropicUnauthorizedException`, `AnthropicBadRequestException` and `AnthropicUnprocessableEntityException`. A status without its own type gets `Anthropic4xxException` or `Anthropic5xxException`. Anything left over becomes `AnthropicUnexpectedStatusCodeException`. The component that makes this selection is `AnthropicExceptionFactory`.